**Why a completed verdict can hide a newer plugin scan in Claude Enterprise**

Reading `completed` for a plugin in the Plugins API does not prove that no scan is running or that the latest one succeeded. Among several scans of a version, the newest completed scan is reported whenever one exists, even if a more recent scan is still `processing` or ended as `errored`. A never-scanned version yields `null`. On the plugin object, this result covers the served version (what members receive) and arrives as `status`, `assessment`, and `reason` inside `content_scan`.